**Reference card: invariants of the `browser_state` block**

Results for the Claude API's browser use tool (`browser_toolset_20260801`) can include a `browser_state` block, in which your application lists open tabs under `tabs` and reports events under `state_changes`. The table pairs each rule with a bug that would break it.

| Rule | Example bug |
| --- | --- |
| A non-empty `tabs` has exactly one `active: true` entry | The active tab closed and no other was marked |
| `tab_id` values are unique | A tab was appended twice |
| Each `tab_opened` names a `tab_id` found in `tabs` | The list was captured before the tab appeared |
| `state_changes` is never empty | A serializer emits `[]` by default |
| One state change per `download_id` in a block | A fast download logged both `download_started` and `download_completed`; send only the latter |
| Entries carry only fields that their `type` declares | `size_bytes` was copied onto `download_started` |
| Fields stay within their limits | A download `url` exceeded 4,096 characters |

With nothing to report, drop `state_changes` or the whole block. The exception to dropping the block is tab management: a successful `list_tabs`, `switch_tab`, `close_tab` or `new_tab` result consists of one `browser_state` block and nothing more, because the API renders the result from it. `new_tab` additionally requires a single `tab_opened` that matches the active tab.

Violations return `invalid_request_error` before Claude runs. Validation covers every browser tool call and result in the conversation, so a faulty block left in the history fails later requests until it is corrected.